**Claude availability in East and Southeast Asia**

Claude is available in fourteen locations in East and Southeast Asia: Brunei, Cambodia, East Timor, Indonesia, Japan, Laos, Malaysia, Mongolia, the Philippines, Singapore, South Korea, Taiwan, Thailand and Vietnam. Anthropic's list of supported locations, found in the Claude Help Center, contains an entry for each.